One refused value is enough to stop an entire Claude Tag settings change for a Slack workspace. Suppose a request sends both `enabled` and `instructions`, and one of the two values is refused: neither setting gets stored, including the one that was fine. This all-or-nothing behavior applies to the Claude API's beta Update Slack Workspace endpoint, reached at `POST /v1/organizations/claude_tag/slack_workspaces/{id}`.